# Code review: releasing an update to an internal Claude plugin

**Context.** A company on an Enterprise plan ships its plugin two ways from one Git repository: through organization settings on claude.ai for chat and Cowork users, and through Claude Code managed settings for developers' machines. The author changed the plugin on a branch and proposed this as the whole release:

```bash
git tag v1.3.0
git push origin v1.3.0
```

The relevant line of the plugin's `plugin.json` was left as it was:

```json
"version": "1.2.0"
```

**Comment 1: the tag won't reach claude.ai members.** Pushing to the repository is how a plugin update is released, but each route picks it up in its own way. Organization sync, which feeds members' claude.ai accounts, doesn't read tags at all. It reads the default branch, so merge this change there. Keep the tag if the team likes it, but a tag alone releases nothing on that route.

**Comment 2: raise `version`.** Because `plugin.json` sets `version`, it has to go up with each release. Claude Code compares that value to decide whether an installed plugin has an update. Requested change:

```diff
-  "version": "1.2.0"
+  "version": "1.3.0"
```

**Comment 3: confirm auto-update for the fleet.** For developers who got the plugin from managed settings, Claude Code refreshes the marketplace (the repository as registered in `extraKnownMarketplaces`) and updates its installed plugins when auto-update is on for that marketplace. Please check with whoever owns the managed settings that it is turned on.

**Verdict:** Changes requested.